**Does Claude's context editing only handle tool uses?**

*I thought clearing tool uses was the one and only strategy in Java. A coworker says thinking can be cleared too. Who's right?*

Your coworker is. The Anthropic Java SDK has two edit strategy classes for context editing, the beta feature that clears content from a conversation's context. `BetaClearToolUses20250919Edit` is the one for tool uses, and `BetaClearThinking20251015Edit` is the one for thinking.

Either strategy is set through the context management config on the request:

```java
.contextManagement(BetaContextManagementConfig.builder()...)
```

Because context editing is beta, call `client.beta().messages()` and import `BetaContextManagementConfig` from `com.anthropic.models.beta.messages`. Run `javap` on the edit classes to get their exact setter names.